All of a media company's Claude Code policy arrives through server-managed settings, so the platform lead put `"allowClaudeInChromeWithManagedMcp": true` there too. This setting is meant to let Claude in Chrome run next to the fixed MCP servers in `managed-mcp.json`. Yet developers running `claude --chrome` still saw Claude Code exit at startup.

The key was in the wrong place. Claude Code reads `allowClaudeInChromeWithManagedMcp` only from sources on the device itself: an MDM-deployed plist, an HKLM registry key, or a system `managed-settings.json` file. That holds even when server-managed settings deliver everything else. Among the device sources, the setting must go in whichever one Claude Code selects on that machine.

The lead moves the key into that device source and confirms that developers run Claude Code v2.1.282 or later. She also checks `deniedMcpServers`, because a `claude-in-chrome` entry there would still block the server.